# Code review: an upload helper built on the Anthropic TypeScript SDK

The submitted change uploads a local JSON file and an in-memory text buffer through `@anthropic-ai/sdk`:

```typescript
const client = new Anthropic({ maxRetries: 0 });

await client.files.upload({ file: fs.createReadStream("/path/to/file") });
await client.files.upload({
  file: toFile(Buffer.from("my bytes"), "file", { type: "text/plain" })
});
```

**The stream loses its JSON type.** An `fs.ReadStream` is a valid `file` value, alongside a `File`, a `Response` from the built-in `fetch`, and the result of `toFile`. A stream has no content type, though, so the SDK labels it `application/octet-stream`. Only a directly passed `File` or `Response` brings its existing type along. Wrap the stream in `toFile()` and set `type`.

**`toFile` is missing its `await`.** The helper wraps a stream, `Buffer` or `Uint8Array` for upload, and the call should be awaited before its value is assigned to `file`. It is imported by name from the main package.

**Retries are off for every call.** Passing `maxRetries: 0` to the constructor disables retries for all requests from this client. The default is 2. If only one call needs a different count, leave the client alone and use the second argument of that call, as in `client.messages.create(params, { maxRetries: 5 })`.

Suggested revision:

```typescript
import fs from "node:fs";
import Anthropic, { toFile } from "@anthropic-ai/sdk";

const client = new Anthropic();

await client.files.upload({
  file: await toFile(fs.createReadStream("/path/to/file"), undefined, {
    type: "application/json"
  })
});
await client.files.upload({
  file: await toFile(Buffer.from("my bytes"), "file", { type: "text/plain" })
});
```